Unset, verify, delete: the last part of moving a Claude API workload to Workload Identity Federation follows that order. Strip `ANTHROPIC_API_KEY` from shell profiles, CI secrets and the container environment, then run the CLI check again and look for federation as the winning source:

```bash
ant auth status
```

Hold on to the static key until the workload is operating on its federated token. After that, remove it at `platform.claude.com/keys/api-keys`, the Claude Console's API keys page.